Hassan is building an internal form that lets department leads register an outside service for their Claude Tag sessions. He needs to know which boxes to mark as mandatory.

His form will call the beta Claude API endpoint Create Bundle Credential, `POST /v1/organizations/claude_tag/bundles/{bundle_id}/credentials`, which adds a secret to a Claude Tag Bundle. Three body fields are required: `allowed_hosts`, the hosts to send the credential to; `auth`, how the credential authenticates; and `display_name`, a single-line name of up to 255 characters. A fourth field, `path_prefixes`, is optional and narrows the credential to paths with certain beginnings.

```json
{
  "display_name": "Library catalog",
  "allowed_hosts": ["catalog.example.org"],
  "auth": {"type": "basic", "username": "staff", "password": "s3cret"},
  "path_prefixes": ["/api"]
}
```

Hassan makes the name a one-line input capped at 255 characters and leaves the paths box optional.